A lab-notebook assistant has a dashboard that labels each answer with the model that wrote it. The developer is watching session events for a signal that a different model stepped in, and none ever arrives.

None will. In self-hosted Claude Managed Agents with the `anthropic` inference provider, server-side fallback lets another Claude model answer a request that a safety classifier declined, and no event reports that it happened.

The evidence is on the session itself. If a fallback model wrote the latest reply, retrieving the session shows that model's ID in place of the agent's own. The dashboard can retrieve the session after a reply and compare the model ID it shows with the model that the agent names; a fallback appears as a different ID. Because what the session shows concerns the latest reply, the comparison belongs right after each reply the dashboard wants to label.